When a vendor's customer expects zero data retention (ZDR) but their Claude API user profile doesn't show approval, the diagnosis begins with the customer. Is the application under review, declined, or still approved? Next, was the profile linked to the organization that Anthropic approved? The vendor then checks its own side: all prerequisites met, the Platform Zero Data Retention terms accepted, and the access type set to `application`. Escalation comes last: for an approved customer whose data retention exemption status remains something other than `active`, the account team can have Anthropic check the user profile.